Input tokens are what a developer pays for when a Claude message includes content from an uploaded file. A cost estimate for an app that asks questions about a stored PDF should count that PDF's content as input in the messages that use it. The estimate can leave out the housekeeping calls, since uploading the PDF, listing files and deleting it are all free operations of the Files API.